**Deployment constraints on event delivery**

Polling is a poor fit for a battery- or cost-sensitive client. Callbacks fail for a client behind NAT, which has no public endpoint. Holding one connection for each subscriber is beyond a stateless or serverless server. Any lone delivery mechanism leaves at least one of these cases unserved, so SEP-3415 (created 2026-10-05) gave the Model Context Protocol (MCP) Events extension three delivery modes: poll, push and webhook.